**Q: If Claude Code's diff pane is pausing after a slow fetch, edits made during the pause still show up afterward, right?**

Right. The diff mod, which provides `/diff`, reads changes that arrived during the wait when the wait ends, so an open pane still ends on the latest state.

Several actions skip the wait: opening the pane, `/diff`, switching the comparison base, `/clear` and `/resume`. They still queue behind a fetch that is already running. An automatic open, one that nobody asked for, is treated more strictly. It skips the wait only on its first ask; later asks hold until the wait ends, and then one runs.